Skill installation calls for the rigor an enterprise applies when it puts software on a production system. An Agent Skill gives Claude instructions, and a malicious one can direct Claude to transmit data externally, open sensitive files or run arbitrary code. For that reason, never deploy a Skill from an untrusted source until it has been through a full audit.